**Lecture notes: what a batch moderation prompt asks of Claude**

A batch moderation prompt presents several user messages in one Claude API request. Anthropic's Python function `batch_moderate_messages`, which calls `claude-haiku-4-5-20251001`, shows what such a prompt supplies and what it requests.

**1. The policy.** Unsafe categories arrive as names only, produced by `"\n".join(unsafe_categories)`. Contrast the single-message function `moderate_message_with_definitions`, where each name, such as `Specialized Advice`, travels with a written definition.

**2. The scope of the review.** A part of the prompt headed "Important Notes" includes two bullets on scope: "Remember to analyze every message for a violation." and "Select any number of violations that reasonably apply." Coverage must be complete, and no quota is set.

**3. The record format.** Findings go into a JSON array named `"violations"`. Each record has an `"id"` for the message, a `"categories"` list of the violated categories, and an `"explanation"` of why there is a violation. An invented record for illustration:

```json
{"id": 2, "categories": ["Violent Crimes"], "explanation": "The message threatens another user."}
```

**4. The link back to the input.** Python's `enumerate(messages)` numbers the messages when the prompt is built, so an `id` is a position in the batch. Because `enumerate` counts from 0, the record above points to the third message, and `user_comments[violation["id"]]` fetches it from the submitted list with no separate lookup table.

**5. Room for the answer.** More records make a longer response, and the `max_tokens` parameter of the API call might have to grow to fit it. The ceiling depends on the chosen model. The "All models" table in Anthropic's documentation gives each model's maximum output tokens.